**`chat_metrics.distinct_files_uploaded_count`**

`chat_metrics.distinct_files_uploaded_count`, in the response of `GET /v1/organizations/analytics/users` (Claude Enterprise plan, `read:analytics` scope), counts the distinct files linked to a claude.ai user. Despite its name, it covers more than uploads: images that Claude's tools return while it works are included too. Files that Claude delivers to the user in Chat are usually not included. An image or PDF uploaded to a chat while code execution and file creation is on often counts as two files, and long text pasted into Chat usually counts as one.